Suppose a URL handed to Claude's web fetch tool returns a ZIP file, or anything else outside text, HTML, and PDF. Such content is subject to a size estimate against the context window space that is left. That check is not applied when the fetch comes from dynamic filtering, the code-based filtering available in `web_fetch_20260209` and later. Otherwise, an estimate that the content won't fit can produce an error result with the code `content_too_large`.